**Q: I'm iterating on my Claude app's prompt against an eval with a train/test split. Can I peek at a few test failures for ideas? It seems harmless.**

It isn't harmless. When you hill-climb (run the eval, read failures, change something, run again), the held-out test split is the only thing separating a real improvement from an overfit one. Once test-case content shapes a change, the test score no longer tells you whether that change generalizes.

Keep a strict wall. The analyzer, meaning whoever or whatever reads failures and proposes changes, opens only train transcripts. Test transcripts stay closed, and nothing from the test cases informs a proposal. The headline score you report then comes from the test split. That separation is what gives the final number its credibility.